# The credential object returned by Update Bundle Credential

In Claude Tag, a Bundle can hold credentials, which are secrets for outside services that Claude Tag attaches to a session's requests to those services. When the Claude API's beta Update Bundle Credential endpoint succeeds, it answers with HTTP 200 and the credential object:

```json
{
  "id": "apc_01SvpyRQK3nN6eH9uhRA7n1q",
  "allowed_hosts": ["api.example.com"],
  "auth": {"headers": [{"name": "Authorization"}], "type": "bearer"},
  "bundle_id": "capp_011CZkZjLP1cWxj5EtMmdgbq",
  "created_at": "2026-12-09T18:00:00Z",
  "display_name": "Internal billing API",
  "last_used_at": null,
  "path_prefixes": ["/api/v1/"],
  "read_only": false,
  "type": "bundle_credential",
  "updated_at": "2026-12-09T18:00:00Z"
}
```

Eleven fields appear at the top level: `id`, `allowed_hosts`, `auth`, `bundle_id`, `created_at`, `display_name`, `last_used_at`, `path_prefixes`, `read_only`, `type` and `updated_at`.

**Identity.** The top-level `type` is `"bundle_credential"`. The prefixes tell the two identifiers apart: a credential's `id` begins with `apc_`, and the `bundle_id` of the Bundle that holds it begins with `capp_`. An update does not change the credential's `id`.

**Authentication.** The nested `auth` object has its own `type`, which names how the credential authenticates and is `"bearer"` here. A bearer credential sends fixed headers, each replacing a header of the same name that the session sent. In this response each header is listed by `name` only, so `Authorization` is visible while the secret value behind it is absent.

**Time.** Both `created_at` and `updated_at` are UTC timestamp strings, as in `"2026-12-09T18:00:00Z"`. The `last_used_at` field can be `null`, as it is above, so code that reads it has to allow for that value.